An analyst at a sportswear company is asked in a meeting which campaigns drew the most clicks last quarter and whether people are seeing the same ads more often than before. The answers are scattered over several ad networks.

The Windsor.ai for Social Ads plugin for Claude includes a skill for questions that span platforms, called `social-ads-insights`. It does four kinds of work on paid social performance: it reports, ranks, compares and trends. Its reach is Meta Ads, TikTok Ads, LinkedIn Ads, Pinterest Ads and Snapchat Ads, all through Windsor.ai, and it uses metrics such as spend, impressions, reach, frequency, clicks and CTR. The analyst's first question is a ranking by clicks, and her second is a trend in frequency. Both the operations and the metrics are among those that the skill names.